**An accepted risk on a control that now reports `passed`**

Your newest stored activity (`attested`, `changed`, or `renewed`) records `accepted_risk`, but the Compliance API's Security posture response has `attestation` `null` and `status` `passed`, `matches_profile`, or `exceeds_baseline`. The daily check rates that Expected. Compare the case where a `null` attestation fits no earlier row of the decision table: that is a Look into, most likely a clear, and it needs one review flag. Both cases end with the same record in your store, a placeholder standing in for what one source lacks.